A reviewer at a pet-boarding platform opens `forward-proxy-ca.crt` and counts two certificates. The file feeds the custom images that let Claude's connector work behind the company's forward proxy, and he can't tell whether the second entry is a leftover.

Timing decides it. In a Claude Enterprise MCP tunnel stack, that file holds two certificate authorities (CAs) only around a change of the forward proxy's CA. Before the change, you put the old and the new certificate in the file together, build the images, pin their digests, and apply the change to the running install. After the proxy has switched, you build, pin, and apply once more with just the new certificate. If the platform's switch is still ahead, two entries are correct. If it has already happened, the second round is still to be done.